Viktor tests plugin changes before his developers receive them. One week a colleague reports new plugin behavior in a Claude Desktop Code session, although Viktor hasn't rolled anything out.

The likely cause is a change in Claude Desktop v20.24353.0 (2027-01-05) for third-party (3P) deployments: plugin marketplaces that are listed in Claude Code's managed settings began to update by themselves in Code sessions. Viktor's marketplace is listed there.

He has two ways to prevent the updates. One is to add this to the marketplace's entry in the managed settings:

```json
"autoUpdate": false
```

The other is to pin the entry to a commit. For marketplaces where he is glad to get changes automatically, he can leave the entry as it is.